The study-plan skill in the law-student plugin of Anthropic's claude-for-legal repository does not schedule the student's life. It works from whatever available hours the student reports, and it warns about inflating that number in these words: "Hours available is what you tell me. If you overstate, the plan will break in week 2. Be honest."